**`except` compared with `only` in web_fetch URL sources**

In the Anthropic Terraform provider, the `anthropic_beta_bedrock_agent` data source describes a Managed Agents agent on Amazon Bedrock. Under `tools.agent_toolset_20260401.configs.web_fetch.url_sources`, two attributes say which tools' results supply URLs that the web_fetch tool may fetch: `client_tool_results` and `server_tool_results`. They share the same four read-only nested attributes, namely `all`, `except`, `none` and `only`. The `all` and `none` attributes have no documented fields of their own.

Under `client_tool_results`, which covers custom tools, `except` and `only` each hold a `tools` list. The two lists follow the same rules and carry opposite meanings.

| | `except.tools` | `only.tools` |
|---|---|---|
| Meaning of a listed tool | Its results do not contribute URLs | Its results contribute URLs |
| Number of entries | Between 1 and 128 | Between 1 and 128 |
| Names | Each entry has a different name | Each entry has a different name |
| Empty list | Rejected | Rejected |
| What to use in place of an empty list | "all", to leave out no tool's results | "none", to allow no tool's results |

The last row follows from what each list does. An exclusion list with nothing in it would exclude no tool, and "all" expresses that case. An inclusion list with nothing in it would admit no tool, and "none" expresses that one.

Entries look the same in both lists. Each has a `name` string that holds the name of the tool. That name is compared exactly, so upper and lower case letters count as different.